**The check of each tunnel when just an Owner account is suspect**

The check of each tunnel decides what gets archived when an Owner's account is the only thing that could be compromised in Claude Enterprise. Run it before archiving any MCP tunnel. A tunnel that shows an unknown certificate or token is archived and taken through the later response steps. Tunnels without one aren't archived. Should no tunnel have an unknown certificate or token, the Owner stops there and tells the engineer who runs the tunnel stack.